The engineer behind a code review bot swaps a tool definition halfway through long sessions. She has told the Claude API to discard mismatched reasoning instead of failing, and now wants a log of what was thrown away so she can find the edits worth removing.

The response already carries that record. On Claude Sonnet 5.6, the prefix check verifies that the system prompt, tools and earlier messages ahead of a returned thinking block are unchanged. When `prefix_mismatch_behavior` is `"drop_block"` (set under `thinking.block_binding`, with the `thinking-binding-controls-2026-08-01` beta header), thinking blocks that fail this check are dropped. The API names them in `input_transformations`, an array at the top level of the response. In the Java and PHP SDKs it is `inputTransformations`, and in C# and Go it is `InputTransformations`. Her logger can read that array on each reply. Dropping blocks can raise output tokens, so the setting is meant as a stopgap.